Message content, in a Claude API request that uses strict tool use, means the prompts sent to Claude and the responses that come back. It is the only place where protected health information (PHI) should appear, because there it is protected under HIPAA safeguards. The schema of a tool marked `strict: true` is not message content, and PHI must never be written into it.